**Reviewing a teammate's Kubernetes change to give our Managed Agents server more room for dynamic workflows. Which keys should the diff touch?**

Look for two keys in the server values file, both under the `server.resources` block. CPU is set with `requests.cpu`, and memory is set with `limits.memory`. Note the asymmetry: the CPU value is under `requests` and the memory value is under `limits`.

For self-hosted Claude Managed Agents, the values should amount to 4 vCPUs and 8 GiB of memory per server, or 9 GiB if you use the Files API. That sizing is for servers whose dynamic workflow runs (beta; an agent's script starts many agents) often near 128 concurrent workflow agents, the maximum with the default `scheduler.max_concurrent_turns`. Docker Compose deployments size the host instead.